# Four Anti-Patterns in Scripts Built Around `ant auth`

These mistakes show up in automation that wraps `ant`, Anthropic's CLI for the Claude API.

## 1. Logging in from a pipeline

Putting `ant auth login` in a CI job, a server start-up script or a container misuses it. Interactive login is for development on your own machine. Non-interactive workloads should authenticate with Workload Identity Federation.

## 2. Gating on the status command

```sh
ant auth status && ./deploy.sh   # wrong
```

`ant auth status` tells a reader which credential source and profile won, when the token `expires`, and which `Config dir` is in use. It only reports, and its exit code doesn't serve as a health check.

## 3. Expecting login to fill in the key variable

A script that reads `ANTHROPIC_API_KEY` directly does not work from a login. The stored profile is found automatically by later `ant` commands and by SDK calls, including a bare `Anthropic()` client. Claude Code and the Claude Agent SDK follow the same profile resolution, with one exception: when `CLAUDE_CONFIG_DIR` is set and that directory holds its own profile (`claude-code-` followed by eight characters).

## 4. Logging out with a proxy still configured

`ant auth logout` deletes the active profile's tokens, and `--all` deletes every profile. From `ant` 2.9.0, logout also revokes tokens, using the profile's saved `base_url` or else `ANTHROPIC_BASE_URL`, so a proxy or gateway named in that variable can receive them. Clear the variable first:

```sh
env -u ANTHROPIC_BASE_URL ant auth logout --all
```

PowerShell has no `env`. Use a new window there, because the assignment clears the variable for that window:

```powershell
$env:ANTHROPIC_BASE_URL = $null; ant auth logout
```